After sending `tools/call`, a client on Model Context Protocol (MCP) version 2026-07-28 needs to know whether the work is finished or the server is waiting for more. A finished, successful request comes back marked `"complete"`, which is how the final `CallToolResult` of a booking is labeled. When the server cannot finish until the client supplies additional input, the result is an `InputRequiredResult` marked `"input_required"`. Both markers are values of the same field on the result, `resultType`.